An operations lead at a travel agency has a working prototype of an AI agent and now wants to run many agents across the business. Her company is an AWS customer, and she needs to know whether the tooling for this is reachable through AWS or only by going to Anthropic directly.

It is reachable through the Claude Platform on AWS. Anthropic said on May 11, 2026 that, starting that day, its customers could deploy agents at scale with Claude Managed Agents. They can also build with tools like code execution, skills and the advisor strategy, and Anthropic notes that there are more beyond these. The reason is that the Claude Platform on AWS carries the full set of Claude API features, so her team can use these agent tools with AWS authentication and billing.